`prevent_destroy = true` guards the settings of a customer-held Amazon S3 bucket in the Enterprise Frontier Safeguards (EFS) Terraform file. It is set on the ownership controls, public access block, versioning, encryption, lifecycle configuration, four inventories and bucket policy, as well as on the bucket and its KMS key:

```hcl
lifecycle {
  prevent_destroy = true
}
```

The IAM roles and their policies lack it. The guard lasts only while a resource's block stays in the file, and deleting a block makes the next apply destroy what it described.